**Can I see how much of the output was reasoning versus the actual answer in the TypeScript Agent SDK, and bill my customers from that split?**

You can see the split, but don't bill from it. The `Usage` type has `output_tokens_details`, which divides billed output by category. Its only field at present is `thinking_tokens`, the number of output tokens the model generated as internal reasoning, with the thinking-block delimiters included. It requires TypeScript SDK v0.3.228 or later, which bundles Claude Code v2.1.228.

The breakdown is meant for observability. `output_tokens` remains the authoritative total, and subtraction only approximates the non-reasoning part:

```typescript
const approxNonReasoning = (usage: Usage) =>
  usage.output_tokens - (usage.output_tokens_details?.thinking_tokens ?? 0);
```

Take these numbers from the result message's `usage`, because streamed assistant messages carry only placeholder counts.